**Troubleshooting: a Claude Haiku 5.5 stream stops early and isn't retried**

**Symptom.** An application streams Messages API responses from `claude-haiku-5-5` and expects a refused request to continue on another model. Sometimes the text stops partway, no error event arrives, and no second model takes over.

**Confirm the cause.** Look at the `message_delta` event near the end of the stream. A `stop_reason` of `"refusal"` means that a safety classifier stopped the response for a possible policy violation. The same event contains `stop_details`, whose `category` and `explanation` fields describe the refusal. Both can be `null`.

**Why no retry happened.** There are two kinds of fallback, meaning a retry of a refused request on a different model, and Claude Haiku 5.5 restricts each:

- Server-side fallback runs the retry inside the API. It isn't available on Claude Haiku 5.5.
- Client-side fallback runs the retry in the SDK. On Claude Haiku 5.5 it covers only some of the refusals that occur in a stream, and the client-side fallback reference lists the covered ones for each SDK.

**Fix.**

1. Remove any reliance on server-side fallback for this model.
2. If you use client-side fallback, check the list for your SDK.
3. Handle the refusals that aren't retried. Test the stop reason at the end of every stream, replace the partial text with a message of your own, and remove the declined turn from the history. While that turn remains, later requests to the same model keep getting refusals.